**Q: We maintain an open-source project and get pull requests from forks, plus issues and comments from strangers. I was about to wire those into the Claude Code Base Action. Any reason not to?**

There is a good reason. Issues, fork pull requests and external comments are untrusted input, and the Claude Code Base Action (`anthropics/claude-code-base-action`) enforces no trust boundaries on its own. Workflows that process such input should use `anthropics/claude-code-action` instead. That action provides actor permission checks and, in pull request contexts, restores project configuration from the base ref. It is also the supported path for those scenarios. With the base action, the caller is responsible for ensuring that the working directory and prompt are trusted.